Stored `system` and `tools` bytes should keep going to Claude API conversations that were in flight when a new version deployed; only new conversations get the new bytes. Any rollout of a different system prompt or tool list is an edit for running conversations, even one that merely moves content out. If the harness cannot serve both versions, in-flight conversations take one cold prompt cache miss and, where the preserved-thinking check is enforced, are rejected until their thinking blocks are dropped.